Preparing a launch page for an app, a marketing manager wants to put the original type designers' names in a headline praising his team's altered edition of their font. The SIL Open Font License 1.1, reproduced in THIRD_PARTY_NOTICES.md in Anthropic's anthropics/skills repository, limits this in condition 4. The names of the Copyright Holder(s) or the Author(s) of the Font Software shall not be used to promote, endorse or advertise any Modified Version, the license's term for a derivative such as his team's edition. There are two exceptions. The names may be used to acknowledge the contributions of those Copyright Holders and Authors, or with their explicit written permission. A credit line acknowledging their work fits the first exception, while the promotional headline needs their written permission.